On a `ResultError` from the Python Agent SDK (`claude-agent-sdk`, 0.2.140 or later), a `stop_reason` of `"refusal"` marks a declined response. Read it from `data["stop_reason"]`, in the raw result message payload. The `subtype` in this case is usually `"success"`. The `terminal_reason` attribute does not single out a refusal, because it can read either `"completed"` or `"api_error"`.

```python
def was_declined(e: ResultError) -> bool:
    return e.data.get("stop_reason") == "refusal"
```